A bicycle shop owner notices that one ad seems to be outperforming the others and asks whether he should put more money behind it. He has said nothing about spending more overall. Under the marketing-campaigns skill of the merchant agent in Anthropic's commerce-agents repository, Claude is told to treat the total campaign budget as fixed unless the operator, the person running the back office, says otherwise. Because the total stays the same, a recommendation to put more behind one campaign names the campaign that gets less.

The skill sets two further conditions on a reallocation. It rests on a measured difference in return between the campaigns, and it is worded as an expectation. The shop owner should get a recommendation that identifies which ad loses budget, cites the measured gap, and describes the improvement as expected.